**Claude Code keys for: changing how much it asks permission, stopping it, undoing a bad turn?**

Three shortcuts cover those:

- **Shift+Tab** cycles through the permission modes, which set how much Claude may do without asking you. The three most used are default, acceptEdits and plan.
- **Ctrl+C** stops Claude in the middle of a task.
- **Esc** pressed twice opens the rewind menu, where you pick an earlier point in the conversation to roll back to, including the file changes that Claude made along the way.

If Claude is heading down the wrong path, press Ctrl+C to halt it, then tap Esc twice and choose the point before things went wrong.